**Does the slide-generation workshop grade decks purely by asking an LLM whether they look good?**

An LLM judge is only one of two layers. *Eval-Driven Agent Development*, the Code with Claude workshop in `eval-driven-agent-development/` of anthropics/cwc-workshops, pairs programmatic `.pptx` XML metrics with LLM-as-judge scoring on the rendered slides. It uses this grader to iterate a Managed Agent that generates PPTX files through six variants: naive, visual, typography, palette, density and QA-loop. Each variant is scored against a suite of 10 tasks, so that every prompt change is, in the workshop's words, "measured, not vibed."